Why does a workspace need its own cloud bucket when it adopts Enterprise Frontier Safeguards (EFS, currently in beta)? EFS stores a record of prompts, responses, and model reasoning that is encrypted in Anthropic's format, and it requires that record to sit in the customer's cloud account. Leaving it in Anthropic-managed storage is not an option. EFS names this encrypted category Sealed Safety Data.